**Oversized desktop screenshots are rejected by the API**

A screenshot that exceeds the model's image limits gets rejected by the Claude API, and nothing in the SDK shrinks it beforehand. If a desktop agent hits this rejection, check the size of the images its driver returns, the driver being your code that operates the desktop. Image sizing is left to you by the computer toolset, which is in beta in Anthropic's Python and TypeScript SDKs.